# Training lab: record your first attestation in claude.ai

This lab is for someone who is allowed to attest on the Security posture page. An attestation is your recorded statement of how the organization stands on a security control. It is not the output of a check.

**Step 1. Find the page.** Open **Organization settings** in claude.ai and choose **Security posture** in the sidebar. The heading at the top reads **Security Center**; you are in the right place.

**Step 2. Pick a control.** You are not limited to controls that need a human decision. Most controls can carry an attestation, and that includes automatic ones such as `sso_enabled`, whether their check currently passes or fails.

**Step 3. State the position.** Choose Completed if the control is in place, Accepted risk if it is not in place and the organization accepts that, or Failed if it is not in place.

**Step 4. Answer the question, if one appears.** The page can ask a question and sometimes requires a reply. Your answer is kept with the attestation as its comment, with a limit of 2,000 characters. Colleagues who follow attestations through the Compliance API will not receive this text: neither the results endpoint nor the Activity Feed carries it, and the feed does not reveal that a comment exists.

**Step 5. Save and note the end date.** The attestation gets an end date 90 days after the save, unless you choose to save it without one.

**Debrief question.** Could a script have done steps 2 to 5 through the Compliance API? It could not. The API reads attestations and has no way to make them, so each one is entered on the page by a person who can attest.